Blocking new SSH sessions on a host where Claude Code's sandbox can't start became possible, in beta, for third-party (3P) deployments with Claude Desktop v6.28899.2 on 2026-11-19. The same setting also refuses new SSH sessions on every Windows host. Some cases fall outside it, and they are listed in the key's help. To turn it on, an administrator sets `sshHostSandboxUnavailable` to `refuse`.